Authenticating with an access token instead of an API key doesn't guarantee that a request from a `limited` networking cloud sandbox gets through. On the calls that the Claude API restricts, failures can hit Claude API access tokens as well as other kinds of Claude credentials. Sandbox code that uses no API key at all can therefore still be affected by the limited-sandbox restrictions in Claude Managed Agents (beta).